**Children of `anthropic.session.turn`**

Inside `anthropic.session.turn`, the OpenTelemetry span that covers an agent turn in Claude Managed Agents, these child spans can appear:

- `anthropic.model_request`, once per model request.
- A tool span, such as `anthropic.tool_use bash`, for each tool that the API runs. Some cases produce no tool span in the turn, and the tool span reference lists them.
- A span for each outcome evaluation.
- Another `anthropic.session.turn`, for a turn that runs on a different thread.